Which headers does a fitness-tracking company's cron job need in order to fetch the signed summary of Anthropic's access records? The same two as any other Compliance API request. The Access Transparency transparency log (beta) expects the Compliance Access Key in `x-api-key`, along with the `anthropic-version` header. This call reads the latest checkpoint, which is that signed summary:

```bash
curl --fail-with-body -sS \
  "https://api.anthropic.com/v1/compliance/transparency_log/checkpoint" \
  -H "x-api-key: $ANTHROPIC_COMPLIANCE_ACCESS_KEY" \
  -H "anthropic-version: 2026-10-21"
```

One precondition lies outside the request itself: the Compliance API must be enabled for the organization. If it isn't, the transparency log endpoints answer `400`. The key needs the `read:compliance_activities` scope.